**Reviewing and removing stored MCP credentials**

Before deleting a credential, it is useful to see which servers it belongs to and whether it is in use. The experimental `mcpdo` client of the MCP Inspector marks credentials held by an open connection with `● live`, and lists the catalog or connection names each one is "known as". A single credential can then be removed by its friendly name or store URL, or all of them at once with `--all --yes`. Viewing is done by `auth/list` and removal by `auth/clear`:

```bash
mcpdo auth/list
mcpdo auth/clear --all --yes
```